**Briefing: questions and answers on the Pathmode MCP Server**

*Which agents does it work with?*
The Pathmode MCP Server connects Claude Code, Cursor and other AI agents to a product team's Intent Layer, Pathmode's name for what those agents are linked to.

*What does Pathmode say the connection is for?*
Pathmode's listing in the Claude marketplace states the goal as agents that "build the right thing, not just any thing." That phrase is the listing's claim about its aim.

*Which tools carry "intent" in their names?*
Eleven do. Those whose names start with get, list or search are `get_current_intent`, `get_intent`, `get_intent_relations`, `list_intents` and `search_intents`. One starts with analyze: `analyze_intent_graph`. Those starting with create or update are `create_intent`, `update_intent` and `update_intent_status`. The remaining pair is `intent_save` and `intent_export`.

*Are there tools named for evidence?*
Three are listed, each with a different verb: `query_evidence`, `create_evidence` and `link_evidence`.

*Which tools are named for implementation?*
There are also three of these. Two of them, `log_implementation_note` and `record_implementation_finding`, name a note and a finding. The third is `verify_implementation`.

*How do these groups compare in size?*
The intent tools outnumber the evidence and implementation tools combined, at eleven to six. Together these 17 tools make up most of the 22 that the Pathmode plugin lists.